Vital Care Finder is a plugin listed in the Claude marketplace, at claude.com/marketplace/plugins/vital-care-finder. It finds and compares doctors in the United States according to four things: specialty, medical need, location, and insurance plan. Its stated purpose is to help people locate both primary care and specialist care anywhere across the United States, and it is added to Claude from its marketplace listing.